**Claude usernames and profiles: the basic concepts**

A Claude username is a public @name that is unique on Claude. It also forms part of the web address of the person's Claude profile, in the pattern claude.ai/u/your-username. The profile is the page where someone can share artifacts they have made.

Profiles and usernames are a beta feature on Ultra plans, and Claude Mobile does not offer profiles. A further condition applies to visibility: a profile can be made public only with a Pro, Max, or Ultra plan, and public profiles are not offered in every region.

The relationship between an account and a username is one to one. An account holds a single username, and that username stays attached to the account on which it was chosen. Once the choice is made, the holder cannot change the name, move it to another account, or sell it. Someone with more than one Claude account therefore has to decide beforehand which account should carry the name.

Holding a username is not proof of identity, and it does not make the holder the owner of the name. Anthropic may change, remove, or reassign a username.

A private profile is not necessarily hidden from everyone. When the profile's owner belongs to a Team or Enterprise organization, other people in that organization may see the owner's username, account name, and photo, along with the artifacts the owner has shared there. This holds even while the profile is set to private.